**Report timing according to tres-report-create**

The `tres-report-create` skill, which generates reports through the TRES Finance plugin for Claude Code, gives a wide range for how long an export takes. Small reports finish in seconds. Large ones, meaning many assets, wide date ranges or large orgs, can need minutes to hours. Because of that spread, the skill directs Claude to set the user's expectations early, and to share the download `link` once the report's `status` is `DONE`.